**Q: When datapack-builder cleans up a company's EBITDA, which kinds of items does it usually look at?**

Six categories appear in the skill's list of common adjustments to EBITDA (earnings before interest, taxes, depreciation and amortization). They are restructuring charges, stock-based compensation, acquisition-related costs, legal settlements and litigation, asset sales or impairments, and related party adjustments. The datapack-builder skill, which belongs to the investment-banking plugin in Anthropic's financial-services GitHub repository, files these under normalization patterns. Each category has its own guidance, and several are conditional: restructuring charges, legal settlements and impairment charges are adjusted only when they are truly non-recurring or isolated.